A technical writer is refining a set of reusable instructions for Claude Code, editing a line, testing it, and editing again. She dreads quitting and relaunching after each change, and one helper she wrote should not clutter the command list.

Claude Code 2.1.0 added automatic skill hot-reload. Skills created or modified in `~/.claude/skills` or `.claude/skills` became immediately available without restarting the session, so she can save an edit and try it in the same session.

The release also made skills from `/skills/` directories visible in the slash command menu by default. To opt a skill out, she puts this line in its frontmatter, the settings block of the skill file:

```yaml
user-invocable: false
```